**Q: Errors tab in Claude Code's `/plugin` panel: `Plugin "<name>" is on in project settings but isn't installed here`. Fix?**

Your project's `.claude/settings.json` enables the plugin, but it hasn't been installed on your machine. Two steps clear it. First, run the install command from the error's guidance line in your shell, replacing `<name>` with the plugin and `<marketplace>` with the catalog it comes from:

```shell
claude plugin install <name>@<marketplace> --scope project
```

Second, go back to your Claude Code session and type:

```text
/reload-plugins
```

Once the reload finishes, the entry is gone from the **Errors** tab and the plugin appears under **Installed**.